**I'm new to this. Setup for our Claude Enterprise MCP tunnel failed with `the CA that you supply is not usable`. How do I find out what's wrong, and what happens to the rejected CA?**

Read on past that phrase, because the remainder of the message names the requirement your certificate authority (CA) has to meet. Satisfy that requirement first.

Sometimes meeting it takes a new CA. In that case, find out whether any install uses the CA that setup refused. If none does, ask an Owner (the Owner or Primary Owner role in claude.ai) to revoke it, and have that done before the new CA is added. The order matters because one tunnel can hold no more than two CAs.